The `journal-entry-prep` skill, part of the Finance & Accounting plugin in Anthropic's `anthropics/knowledge-work-plugins` GitHub repository, includes a typical approval matrix that names who signs off on each type of journal entry. Its first row covers standard recurring entries, which the accounting manager approves at any amount. A note under the matrix says: "Thresholds should be set based on your organization's materiality and risk tolerance."